**Code review: rolling a Claude Tag Bundle out across a Slack workspace**

The pull request adds this call to the Claude API's beta Attach Bundle endpoint, with the stated goal of targeting the team's whole Slack workspace:

```bash
curl https://api.anthropic.com/v1/organizations/claude_tag/bundles/$BUNDLE_ID/targets \
    -H 'Content-Type: application/json' \
    -H 'anthropic-version: 2026-10-21' \
    -H 'anthropic-beta: experimental-claude-tag-2026-10-21' \
    -H "Authorization: Bearer $ANTHROPIC_API_KEY" \
    -d '{
          "slack_channel_id": "slch_01SvpyRQK3nN6eH9uhRA7n1q",
          "type": "slack_channel"
        }'
```

**Target.** This is a well-formed request for one channel, with both fields at the top level of the body, but it does not match the goal. A workspace target needs `type: "slack_workspace"` and `slack_workspace_id`, a string of 8 to 64 characters starting with `slws_`. Please replace the last argument:

```bash
    -d "{\"slack_workspace_id\": \"$SLACK_WORKSPACE_ID\", \"type\": \"slack_workspace\"}"
```

**Reruns.** The description asks whether running the script twice is a problem. It is not: attaching a Bundle to a workspace or channel that already has it returns the existing Bundle Target, the object that records the attachment.

**Saved identifier.** Storing the returned `id` is reasonable. It begins with `btgt_`, is unique among Bundle Targets, and comes out the same for the same Bundle and target, also after a detach followed by a new attach. Treat it as opaque.

**Errors.** The script does nothing with failures. Print `error.details.error_code` on a 403, since that field separates `api_key_scope_missing`, `claude_tag_writes_not_enabled`, `compliance_configuration_restricted` and `organization_level_scoped_api_key_required`. The general HTTP errors can occur as well, so handle other statuses too.